**Can't find the refresh button on the Code Modernization pane. How do I update it?**

There is no refresh button to find. The Code Modernization plugin's live progress pane, an early-access feature for Claude Code, takes what it shows from files on disk, such as the ones the plugin's commands write under `analysis/<system>/` and `modernized/<system>/`, and it rereads them without being asked. That happens at three moments: after a command writes, when a turn ends, and every 20 seconds while the session is idle. When no command is writing and no turn is ending, the 20-second idle reread is what brings the pane up to date.